**A slide in our onboarding deck reads "Claude context editing: zero data retention yes, HIPAA yes, no caveats." Is that accurate?**

Only the first item is right, and it needs a caveat. Context editing is the beta Claude Platform feature that clears old tool results or thinking blocks from a conversation, used by calling `/v1/messages` with `context_management`. It is eligible for zero data retention (ZDR), but restrictions apply to Covered Models, so "no caveats" should come off the slide. The HIPAA item is wrong: context editing is not HIPAA eligible. A corrected line would read, "Context editing (`/v1/messages` with `context_management`, beta): ZDR eligible, with restrictions for Covered Models; HIPAA not eligible."